Yuki, an independent market researcher, pays for a Claude subscription and often works for clients in other countries. While reviewing her expenses, she wonders which place's tax rules her account falls under and what detail decides that.

For a paid Claude account, the billing address determines the tax jurisdiction, which is the region whose tax rules apply. The billing address on Yuki's account is therefore the detail to check. The Claude Help Center article "Understanding your billing address and tax calculation" explains how to view or update that address.

If she does change it, she should expect the effect only going forward. Updates to billing details apply to future billing cycles, and previously completed invoices cannot be updated retroactively. An address also matters at signup for Pro, Max, or Ultra, where the optional Tax or VAT ID field appears only if the entered address is eligible for tax purposes.